**`is_error` and `content` in a custom tool result**

`is_error` marks whether a `user.custom_tool_result` event in Claude Managed Agents reports a failure, and `content` holds text blocks that the agent reads. The event names its call through `custom_tool_use_id`. In the Python reference client for async tools, a tool that succeeds sends its text with `is_error` False, or "(no output)" if the text is empty. A tool that raises sends `f"{call.name} failed: {error}"` with `is_error` True.

```python
client.beta.sessions.events.send(session.id, events=[{
    "type": "user.custom_tool_result",
    "custom_tool_use_id": call.id,
    "content": [{"type": "text", "text": text}],
    "is_error": is_error,
}])
```